Before his company's recruiters install a new hiring add-on for Claude, an IT administrator is asked to write down what it exposes. He needs a count and exact names for his software inventory. The Metaview plugin's page in the Claude marketplace gives both under the heading "Tools," where it lists 16 tools, the named operations that the plugin makes available in Claude. Five of them are:

```
get_user_context
search_conversations
group_conversations
get_chart_data
get_enrichment_status
```

The other eleven have names that refer to fields, reports, sequences and send-on-behalf permissions. Metaview describes itself on that page as "The AI platform for recruiting." The administrator records the total as 16 and copies each name with its lowercase letters and underscores.